`SummaryIndexedVectorDB`, a Python class in the Claude Cookbook guide to retrieval augmented generation (RAG) published July 2, 2024, creates its document embeddings with Voyage AI's `voyage-2` model. It sends texts in slices of 128, collects one list of embeddings per slice, and then flattens those lists into `self.embeddings`. Here `self.client` is a `voyageai.Client`.

```python
batch_size = 128
result = [
    self.client.embed(texts[i : i + batch_size], model="voyage-2").embeddings
    for i in range(0, len(texts), batch_size)
]
self.embeddings = [embedding for batch in result for embedding in batch]
```